**Pull request description: add `get_room_booking` to the facilities agent**

*What changes.* This PR gives our Claude Managed Agents (beta) facilities agent a custom tool, meaning a tool our own code runs, served by the Python SDK worker in the self-hosted sandbox.

*Agent side.* A new `custom` entry joins the agent's `tools`. Next to `type`, `name` and `description`, the `input_schema` spells out the arguments: an object with one required string.

```json
{
  "type": "custom",
  "name": "get_room_booking",
  "description": "Look up a meeting room booking by booking ID.",
  "input_schema": {
    "type": "object",
    "properties": {
      "booking_id": { "type": "string", "description": "The booking ID" }
    },
    "required": ["booking_id"]
  }
}
```

*Worker side.* Three SDK modules supply the imports: `anthropic`, `anthropic.lib.environments` and `anthropic.lib.tools.agent_toolset`.

```python
from anthropic import AsyncAnthropic, beta_async_tool
from anthropic.lib.environments import EnvironmentWorker
from anthropic.lib.tools.agent_toolset import beta_agent_toolset_20260401


@beta_async_tool
async def get_room_booking(booking_id: str) -> str:
    """Look up a meeting room booking by booking ID."""
    return f"Booking {booking_id}: confirmed"
```

Two arguments to `EnvironmentWorker` matter for this change:

```python
workdir="/workspace",
tools=lambda env: [*beta_agent_toolset_20260401(env), get_room_booking],
```

*Please check when reviewing:*

1. The declared `name` and the decorated function are both `get_room_booking`. That shared name is how the declaration and the implementation find each other.
2. The `tools` factory still unpacks `beta_agent_toolset_20260401(env)` before listing the new function, so the worker serves the built-in toolset and the custom tool together.
3. The function body is a placeholder. The real lookup runs on the worker host and can call whatever the sandbox can reach.

*Deployment note.* The `workdir` path has to exist before the worker starts, so the rollout must create `/workspace` first.